**Working with a Statsig project from inside Claude**

Someone who wants to look through experiments, check feature flags, or manage the configuration of a Statsig project can do those three things from Claude. What makes this possible is a connector that ties Claude to the Statsig project, within the access the user grants when signing in. On the Claude marketplace, that connector appears among the plugins under the name Statsig.